**Pinned and unpinned identities in Anthropic's Terraform provider**

Each provider block acts as one identity on the Claude API. A configuration that needs several identities declares an aliased block for every one beyond the first. Resources choose among blocks with the `provider` argument, and modules with `providers`.

```hcl
provider "anthropic" {
  organization_id = var.organization_id
}

provider "anthropic" {
  alias           = "research"
  organization_id = var.research_organization_id
  profile         = "research"
}

module "research" {
  source    = "./modules/research"
  providers = { anthropic = anthropic.research }
}
```

The second block is pinned: it uses the profile from `ant auth login --profile research` and nothing else. The first is unpinned and accepts whatever the environment supplies, such as a federation profile in `ANTHROPIC_PROFILE` or the active login profile.

Signing in to create the research profile also activates it, so the first block begins to use it, unless an environment variable comes earlier in the lookup order. In this example that profile belongs to a different organization, and the provider reports an error before any plan or apply. Running `ant profile activate default` restores the earlier state.

The `workspace_id` argument gives a similar guard one level down. In a configuration that manages Managed Agents resources inside a workspace that another Terraform configuration created, set it in the provider block, and the provider stops whenever the credential acts in a different workspace. A personal or service account key scoped to the organization is the exception: there, `workspace_id` selects the workspace, and the credential doesn't.

One kind of aliased block can't set `workspace_id` at all: the organization-level block (for instance `alias = "admin"` with `profile = "admin"`) that sits beside a workspace-level default block and that each organization resource or data source names in its `provider` line.